**Q: How do I check or modify an existing message in the Claude C# SDK v13? My `with` expression on `MessageParam` is rejected.**

In v13 (API version `2026-10-21`), `MessageParam` is a union of per-role classes. It still exposes `Role` and `Content`, but only for reading. Apply `with` to the role's class, which you get from `TryPickUser`, `TryPickAssistant`, `TryPickSystem`, `Switch`, or `Match`.

For role checks, `Role` now holds a `MessageParamRole`, or a `BetaMessageParamRole` in beta:

```csharp
// Before (v12)
if (message.Role.Value() == Role.Assistant) { }

// After (v13)
if (message.Role.Value() == MessageParamRole.Assistant) { }
```

Beta code also needs a null check: `BetaMessageParam.Content` may be `null`, because `BetaSystemMessageParam` treats `Content` as optional.